Six breakdowns sit on the whiteboard at a cruise line: project, model, ship, deck, route and vendor. The developer knows that the Usage and Cost Analytics API allows five dimensions in `group_by` and starts deciding which one to cut.

All six can stay, because the last four are project tags, and project tags don't count toward the five. `claude_project_id` does count, so this request uses two:

```
group_by[]=claude_project_id
group_by[]=model
group_by[]=tags.claude_project[ship]
group_by[]=tags.claude_project[deck]
group_by[]=tags.claude_project[route]
group_by[]=tags.claude_project[vendor]
```

Adding `model` has other effects on a request grouped by project or project tag. `ending_at` is required, the range is at most 3 days, `time_bucket_width` must be `1d` or unset, and up to 5 project tags are allowed. A broken limit returns a `400` error. This grouping is in beta under the header `analytics-usage-cost-2026-08-24`.